Three tasks come up at the beginning of a project on Claude Platform. The developer selects a Claude model, decides on a way to build, and installs an SDK, meaning a software development kit. A team adding Claude to an existing application can find help with all three at platform.claude.com/docs/en/home, the resource Anthropic labels Start building with Claude.